**Is there a Similarweb integration for Claude?**

Yes. Similarweb is listed as a plugin in the Claude marketplace on claude.com, at claude.com/marketplace/plugins/similarweb. The listing sums up the plugin in one line: "Real time web, mobile app, and market data." It carries an "Add to Claude" button, which is how the plugin gets added to Claude. The three kinds of data in that summary line show its scope, since it covers mobile apps and markets as well as websites. The description of the data as real time is the listing's own wording.